An exact match calls for a keyword search, whether the tool being queried is a chat platform or a knowledge base. A conceptual question put to a knowledge base calls for semantic search instead, and in chat the semantic route is a natural-language query, used when appropriate. Claude receives this split from the `search` skill of the enterprise-search plugin, found in Anthropic's GitHub repository anthropics/knowledge-work-plugins.